An account director dreads getting a sprawling list of clusters from her call transcripts, where a remark made once on one call takes as much space as the complaint heard all quarter. She needs something that product and marketing colleagues will read and act on.

Two details in a Claude Cowork prompt shape the result. Naming the audience, product and marketing, tells Cowork to write a brief and to lead with what those teams act on, instead of producing a spreadsheet or a raw cluster dump. Setting a length of one page forces ranking by frequency, so the long tail of one-off mentions doesn't bury the few themes that matter. One sentence carries both:

```
Write the one-page themes brief to the folder for product and marketing.
```